A cover-letter drafting tool waits for the whole letter from the Claude API and then reveals it with a fake typewriter animation. Job seekers sit through the real wait first and the animation second.

Streaming replaces that trick. It lets Claude start sending back its response before the full output is complete, so users see the text in real time as the model produces it. This can significantly improve the application's perceived responsiveness, that is, how fast it feels to the person watching.

With streaming enabled, the application processes output as it arrives. The drafting tool can append each new piece of text to the editor pane, and it can perform other tasks in parallel, such as loading the user's saved job posting in a side panel. The animation code can be deleted, since the letter now appears progressively on its own.